A product manager pastes his team's spec format into every conversation because the product management package he installed in Claude Cowork writes specs in a generic style. He would rather fix the package once.

That package is a plugin, a bundle of skills built around a job, and any installed plugin can be customized. He goes to Customize → Plugins → [Plugin name] and clicks Customize. A new Cowork task opens, in which he and Claude tailor the plugin together.

As a starter prompt, he can point Claude to specific assets, share context about how the team works, or upload examples to use as a base, such as a few finished specs. Claude then adapts the plugin in place so that it reflects his team's context.